**Q: Say our knowledge base says one thing and an old support ticket says another. What is Claude supposed to do with that under `/customer-research`?**

The customer-research skill in Anthropic's customer-support plugin gives Claude five steps for disagreeing sources. It first notes the contradiction explicitly. It then identifies which of the two is more authoritative or more recent, presents both perspectives with context, and recommends how to resolve the discrepancy. The fifth step applies only if the answer is going to a customer: Claude uses the most conservative or cautious answer until the conflict is resolved. In your example, the research would show both the knowledge base version and the ticket version, along with an assessment of which is more authoritative or more recent.